Suppose an application sends Claude a question along with the web search tool, and Claude performs searches before answering. The cost has a part for everything the model read, tool definitions in `tools` included, a part for what the model wrote, and a charge for each search. Those parts match how the Claude API prices tool use: total input tokens, output tokens, and usage-based pricing that is limited to server-side tools, meaning the tools that Anthropic runs. With only client-side tools, which the application runs itself, the first two parts make up the price.